**Reviewing Poptin results from Claude**

When the job is to see how Poptin popups and email campaigns have performed, to look at the segments already saved, or to get a list of the contact-property definitions, the Poptin plugin for Claude ("Email Marketing & Pop Ups - Poptin") has a skill for it. Working from the connected Poptin account, that skill is `analyze-poptin-performance`.